`TokenBroker`, `MeetingService`, `WebhookIngress` and `ProjectionWorker` are the four components in the design from the Zoom plugin's "Meeting + Webhooks + OAuth Refresh Orchestration" guide, a reference in the partner-built Claude plugin.

- `TokenBroker` is a central access token cache with a refresh lock.
- `MeetingService` makes REST calls using the broker.
- `WebhookIngress` performs signature validation and URL validation and enqueues events.
- `ProjectionWorker` applies events to meeting state.